The SignWell plugin on the Claude marketplace is a Model Context Protocol (MCP) server whose e-signature workflows cover templates as well as documents. Its listing names six template tools:

```
template_create
template_update
template_get
template_list
template_delete
template_create_document
```

Among the server's 14 tools, `template_update` and `template_delete` are the only ones with "update" or "delete" in their names.